Suppose a customer asks a Claude support chatbot about car insurance coverage, leaves for another page, and comes back to the conversation afterward. The answer, which was streamed to the screen in chunks of text, should still be there to read. Developers support this by implementing a mechanism that saves the full response, one of the four steps of adding streaming to the chatbot.